**Q: With Brex's AI, can a finance team really just upload its expense policy instead of coding it into rules?**

Yes, according to Anthropic's customer case study on Brex. One of the capabilities that Claude powers in Brex's rebuilt spend management platform is AI-powered policy interpretation. Finance teams can upload their policy documents directly into the system in place of setting up complex rule configurations. The AI interprets those documents itself, and the study says this eliminates the need to translate policies into technical rules or decision trees. Brex runs Claude in Amazon Bedrock.